Two agents at a translation agency are currently paused after an automated review. One is obsolete, but the glossary agent is needed next week. Meanwhile, the server administrator has a ticket to disable the review feature on the server today.

Order matters here. On a self-hosted Claude Managed Agents server, once risk detection is turned off at the server level, the console can't resume paused agents. The administrator should therefore click **Resume** on the glossary agent's page first. The obsolete agent can stay paused.

Next, the administrator sets `serve: false` under `risk_detection` in the settings file:

```yaml
risk_detection:
  serve: false
```

The change then has to be applied. On Docker Compose, a `CMA_RISK_DETECTION__SERVE` line in `.env` overrides the file, so that line must be deleted, followed by the Docker Compose restart step.